Partial-to-full fallback is a client duty when reading tiles of the Access Transparency transparency log (beta) through the Compliance API. A partial tile, requested with the `.p/{width}` suffix, is the form a tile has before it fills. After the tile fills, asking for that earlier form can return `404` although the full tile exists. The tlog-tiles specification assigns the fallback to the client, and standard clients already perform it.